Upcoming contract renewals are posted on a schedule, once a week by default, by an agent in Claude's Commercial Legal plugin. The information comes from a check of the renewal register, and the destination is whichever channel is named in `~/.claude/plugins/config/claude-for-legal/commercial-legal/CLAUDE.md`. The scheduled agent that does the checking and posting is renewal-watcher.